**Chat and session tags: the two jobs they suit**

Chat and session tags, which label chats and Claude Code or Cowork sessions outside claude.ai projects, belong in a Usage and Cost Analytics API report in two situations. The first is charging costs back to departments or clients whose work is partly outside projects. The second is identifying the people whose usage isn't assigned to a department. A report by project tag is the right choice when only project tags should count. These reports are in beta for eligible Claude Enterprise organizations.